`evaluation` (`Evaluation` in C# and Go) appears next to `evaluated_permission` on tool call events in Claude Managed Agents (beta), and together they show how a call was evaluated. The events that carry them are `agent.tool_use`, for prebuilt tools such as bash and file operations, and `agent.mcp_tool_use`, for MCP server tools. `evaluation` is usually present, but it can be missing. The output of the tool comes in a separate event, either `agent.tool_result` or `agent.mcp_tool_result`.